**Where skills beat CLAUDE.md in Claude Code**

Skills in Claude Code are sets of instructions that load on demand, when Claude matches a request to them. That makes them a better choice than CLAUDE.md, the file loaded into every conversation, for three kinds of content: task-specific expertise, knowledge that is only relevant sometimes, and detailed procedures that would clutter every conversation if they were always present.